**Our shared request builder always adds `top_p` and `top_k`. Is it enough to strip `temperature` for Claude Haiku 5.5?**

It isn't enough. All three sampling parameters, `temperature`, `top_p` and `top_k`, should come out of Messages API requests when you migrate to Claude Haiku 5.5. This applies whichever model you start from: Claude Haiku 4.5, Claude Haiku 3.5 or Claude Haiku 3. The instruction is to remove the fields, so swapping in different values doesn't complete the step.

Since your builder injects them for every call, make the change there so that requests for `claude-haiku-5-5` go out without any of the three:

```json
{
  "model": "claude-haiku-5-5",
  "max_tokens": 16000,
  "messages": [{ "role": "user", "content": "..." }]
}
```